**My `otelHeadersHelper` setting seems to be ignored since I signed in to Claude Code through our agency's Claude for Government gateway. Is something broken?**

Nothing is broken. After sign-in, the organization's Claude for Government settings turn off six Claude Code settings:

- `apiKeyHelper`
- `proxyAuthHelper`
- `awsAuthRefresh`
- `awsCredentialExport`
- `gcpAuthRefresh`
- `otelHeadersHelper`

They are turned off wherever they are set, so moving one to a different settings location doesn't bring it back. This applies to the Claude Code command-line tool, which is in early access in Claude for Government. If your agency's proxy needs `proxyAuthHelper`, the administrators should raise that with their Anthropic representative before they deploy.